`claude_code_default_worker_pool_id` is a string setting in the response of the Compliance API's Get effective organization settings endpoint, `GET /v1/compliance/organizations/{organization_id}/settings`. It holds the ID of the default pool of self-hosted runners for Claude Code cloud sessions. In the admin console, the matching setting is labeled "Default environment". As with every setting of `type: "string"`, a null `value` means that nothing is configured.

```json
{
  "type": "string",
  "name": "claude_code_default_worker_pool_id",
  "value": null
}
```